# Replacing a goal versus raising it in /math-proof:siege

In the siege skill of the math-proof plugin, a judge sub-agent directs rounds of worker queries toward one goal, recorded in a claims ledger on a line tagged [GOAL]. That goal can move. At any planning step after the first, the judge may write a new OPEN [GOAL] line, either as a replacement or as a raise, although its instructions say this freedom is no reason to aim low in round 1.

| | Replace | Raise |
|---|---|---|
| Trigger | The goal is false, ill-posed or already known, or it is narrower than or different from the claim the problem poses | The goal is PROVED and a more significant result looks within reach of the remaining rounds |
| New goal | A new statement, or the posed claim when the old goal missed it | A stronger statement, or the general case of what was proved |
| Old [GOAL] line | Retracted | Kept in force |
| Proved work | Re-entered as an ordinary untagged PROVED line if the proof stands | Stays, with its [AUDIT] lines (records of verify-query checks), as ordinary entries |

A goal narrower than the posed claim is replaced even when it was already PROVED. Moving to the posed claim counts as a replacement, not a raise.

A raise is always an OPEN [GOAL] line with the locator roundN_plan, N being the current round. The judge must never enter a PROVED [GOAL] line claiming more than the result files prove. When the problem posed the claim and it is proved as posed, no raise exists, and the judge concludes.

The result kept after a raise is what the final document presents if the raised goal is not reached. One exception applies: if a verify query finds a gap in that earlier proof, its PROVED [GOAL] line must be retracted, and the judge decides afresh which statement is the goal.